Which column should be the primary key? A developer at a bike-sharing company is designing a table to tie together Anthropic's investigation requests, the team's replies, and API lookups, and is about to generate UUIDs for the job.

No new key is needed. In Enterprise Frontier Safeguards (beta) on Claude Platform, each Safety Case, a request to investigate a set of messages, carries an `id` that starts with `rvc_`, such as `rvc_01Hq3Zt8KpWv5NcR2yLbXs7D`. That value names the Safety Case file (`review-cases/<id>.json` on Amazon S3) and your response file, and the Safety Cases API uses the same ID.

A second column can hold `workspace_id`, the ID of the workspace that sent the messages. It starts with `wrkspc_`. The column has to be nullable, because the field is `null` when the messages name no workspace.